Tool executions on your side of a Managed Agents session can appear in OpenTelemetry traces next to your request spans. This happens for every tool run through the session tool runner of the Anthropic SDK for Go, Python, or TypeScript, which are the three languages named for this behavior. It is part of SDK tracing, which supports Managed Agents for any model on Claude Platform on AWS, the Claude API, and the Anthropic managed form of Claude Models on Google Cloud.